**Bug hunt: three defects in a Go SPIFFE integration with the Claude API**

This fragment uses the Anthropic Go SDK (`github.com/anthropics/anthropic-sdk-go/v2`) with go-spiffe v2's `workloadapi` and `svid/jwtsvid` packages. `source` was opened once with `workloadapi.NewJWTSource(ctx)`. A JWT-SVID is the signed SPIFFE identity token that Anthropic exchanges for an access token. Find the problems before reading on.

```go
fetch := func() string {
	svid, _ := source.FetchJWTSVID(ctx, jwtsvid.Params{Audience: "https://api.anthropic.com"})
	return svid.Marshal()
}
client := anthropic.NewClient(option.WithFederationTokenProvider(fetch))
```

**Defect 1: the signature.** The provider's type is `func(ctx context.Context) (string, error)`.

**Defect 2: the dropped error.** A failed fetch should return `"", err`.

**Defect 3: the missing argument.** The option also needs an `option.FederationOptions` struct.

The repaired program body, including a request:

```go
source, err := workloadapi.NewJWTSource(ctx)
if err != nil {
	panic(err)
}
defer source.Close()

fetch := func(ctx context.Context) (string, error) {
	svid, err := source.FetchJWTSVID(ctx, jwtsvid.Params{Audience: "https://api.anthropic.com"})
	if err != nil {
		return "", err
	}
	return svid.Marshal(), nil
}
client := anthropic.NewClient(option.WithFederationTokenProvider(fetch, option.FederationOptions{
	FederationRuleID: os.Getenv("ANTHROPIC_FEDERATION_RULE_ID"),
	OrganizationID:   os.Getenv("ANTHROPIC_ORGANIZATION_ID"),
	ServiceAccountID: os.Getenv("ANTHROPIC_SERVICE_ACCOUNT_ID"),
	WorkspaceID:      os.Getenv("ANTHROPIC_WORKSPACE_ID"),
}))

message, err := client.Messages.New(ctx, anthropic.MessageNewParams{
	Model:     anthropic.ModelClaudeOpus5_6,
	MaxTokens: 1024,
	Messages: []anthropic.MessageParam{
		anthropic.NewUserMessage(anthropic.NewTextBlock("Hello, Claude")),
	},
})
if err != nil {
	panic(err)
}
for _, block := range message.Content {
	if textBlock, ok := block.AsAny().(anthropic.TextBlock); ok {
		fmt.Println(textBlock.Text)
		break
	}
}
```

The loop walks `message.Content` and prints the first block that turns out to be an `anthropic.TextBlock`.

**Follow-up: how would a TypeScript or C# port authenticate?** Outside Python and Go, the documented route uses a file. Obtain the JWT-SVID from that runtime's SPIFFE Workload API client or from `spire-agent api fetch jwt`, save it, and point `ANTHROPIC_IDENTITY_TOKEN_FILE` at the saved path, exactly as with a file that spiffe-helper maintains.